A moving company runs three jobs on the Claude API, and its developer planned to give all of them the same token cap. The jobs misbehave differently: customers wait on screen for an estimate, a truck-scheduling agent sometimes circles, and packing guides come out too long.

The limit should count whatever the problem is made of.

For the estimate, a user is waiting, so the limit is on seconds: a task timeout enforced by the code, plus the elapsed time shown to Claude. For the scheduler, loops are the risk, so the limit is on calls: a cap on calls per task in the code, with a last-call message before it. For the guides, replies run long, so the limit is on tokens: `max_tokens` as the API's backstop on one response, and a task budget that Claude sees across a loop.

Each limit goes above what healthy tasks need and is checked on the eval.